Most turns in a chess-coaching chat are small talk about openings, but now and then a student pastes a tricky endgame that deserves more work from the model. The developer wants to change that level at the point in the conversation where it matters. Per-message `effort` does so: it is set through `output_config` on a system message.

This is a beta, enabled with `mid-conversation-output-config-2026-07-01`, on the Claude API, Claude Platform on AWS, Amazon Bedrock, Vertex AI and Microsoft Foundry. On the Claude API and Google Cloud Vertex AI, any organization that sends the header can use it.

It supports Claude Fable 5.2, Mythos 5.2, Fable 5.1, Mythos 5.1, Opus 5, Opus 5.6, Sonnet 5.6, Opus 5.5, Sonnet 5.5 and Haiku 5.5, the last two with thinking on only. Some platforms cover fewer of these, so the developer should confirm the pairing of model and platform.